**Using EFS on Bedrock versus offering it to customers: same steps?**

*We've read the instructions for setting up Enterprise Frontier Safeguards on Amazon Bedrock. Our goal is different, though: our customers are the ones who would get EFS, through us. I assume we just repeat those steps for each customer?*

That case has its own instructions. To offer Enterprise Frontier Safeguards (EFS) to your own customers on Amazon Bedrock, follow the guide titled "Offer Enterprise Frontier Safeguards on Amazon Bedrock". It takes the place of the "Enterprise Frontier Safeguards on Amazon Bedrock" setup page, which is for an organization that uses EFS on Bedrock itself and which points to AWS's setup guide. Choose by who receives the feature, and keep in mind that EFS on Bedrock is in beta.